**Troubleshooting: problems after turning on redaction in the self-hosted Agent Proxy**

Claude Code's self-hosted Agent Proxy can replace listed header and query values with `redacted-by-agent-proxy` in the check it sends to Anthropic. These symptoms can follow a change to the redact settings.

**The proxy won't start after a header was added.** Look in `SELF_HOSTED_AGENT_PROXY_REDACT_HEADERS` for a refused name. The proxy rejects headers that Anthropic's check reads or that frame the request, for example `Content-Type`, `Content-Length`, `User-Agent`, `Origin`, or a method or path override. A name containing `*` is rejected, and so is `Authorization`, since the proxy already removes that value from every check. Delete the entry.

**The proxy won't start after a query parameter was added.** `SELF_HOSTED_AGENT_PROXY_REDACT_QUERY_KEYS` can't contain `x-id`, `uploadType`, `alt`, or `predefinedAcl`, whatever the letter case.

**Requests come back with 400.** While query redaction is on, a raw `;` or `#` next to a listed parameter draws a 400. Have the tool encode them as `%3B` and `%23`. A broken percent escape produces the same answer when it appears in any parameter's name or in the value of a listed parameter.

**A Claude Tag bundle rule stopped blocking.** The rule may compare a value that is now redacted. The check holds the placeholder, so the comparison no longer matches and the requests aren't blocked by it. Remove that name from the redact setting, because values that bundle rules compare shouldn't be redacted.

**A bundle rule matches every request that has a certain header or parameter.** A rule using `!=` or another negated test matches all requests carrying the redacted header or parameter. Rules that test only for existence are unaffected and behave as they did before.